**Will old code that sends `files-api-2025-04-14` or `skills-2025-10-02` break?**

*We have a service on the Claude API that still sets these two beta headers. Now that Files and Skills have left beta, do we need an emergency patch?*

No emergency patch is needed. Requests that still send `files-api-2025-04-14` (the former Files API beta header) or `skills-2025-10-02` (the former Skills API beta header) keep working. The headers do still have an effect, though: a request carrying one gets the old beta response shape.

Plan the cleanup with that in mind. Both APIs work with no beta header, but dropping the header also means leaving the old beta shapes behind, so check the code that parses those responses as part of the same change.